**Hi! I generate our agent's Terraform from a script, and the list of custom tools that web_fetch shouldn't take URLs from sometimes comes out empty. What happens then, and is there a size limit?**

An empty list is rejected. In the Anthropic Terraform provider's `anthropic_beta_agent` resource, `web_fetch.url_sources.client_tool_results.except.tools` lists the tools whose results do not contribute URLs that web_fetch may fetch. It takes between 1 and 128 entries, and each entry must have a different name.

When your script has nothing to exclude, have it use "all", which leaves out no tool's results:

```terraform
client_tool_results = { all = {} }
```

Duplicates need removing too, since two entries in the `except` list can't share a name.